**Default state of Cowork's built-in browser**

*Built-in browser for Cowork: where's the setting, and is it off by default on Enterprise the way cloud sessions are?*

The setting is in **Organization settings > Capabilities** (https://claude.ai/admin-settings/capabilities), for Team and Enterprise organizations where Chat and Cowork are separate options. It controls the browser inside the Claude desktop app that Claude uses to open websites during Cowork tasks.

Its default differs from that of Cowork in the cloud. On Team plans the built-in browser is on by default. On Enterprise plans it is also on by default, unless you've turned it off.

If your organization has enabled HIPAA, the Unified Claude Coverage for HIPAA customers terms say whether the built-in browser is available.